Each morning a night-shift analyst at a logistics firm hands over hundreds of unread alerts, and nobody knows which ones deserve attention first. Anthropic's Zero Trust for AI agents guide recommends putting a model at the front of the alert queue, so that every inbound alert gets an automated first-pass investigation before a human sees it.

The guide describes a triage agent with two kinds of access: read-only access to the organization's SIEM, and a well-scoped set of query tools. With those, the agent can direct analyst attention to the alerts that most need human judgement. Its SIEM access is read-only, and the firm's analysts spend their time on the cases it surfaces.